**Three edits that can fail on preserved thinking models**

Models with preserved thinking can return a 400 error on the Claude API when a request sends thinking blocks (Claude's earlier reasoning) back after part of the prompt was edited. The three risky edits are changes to the tools, to the system prompt, or to an earlier message. For these models, the consequence is therefore not limited to a prompt cache miss. Where supported, appending a mid-conversation system message (`{"role": "system"}`) changes instructions without such an edit.